**Huge chat, huge response. Can I split it up?**

*One of our claude.ai chats is extremely long, and the Compliance API returned the whole thing in one go. I'd prefer smaller pieces.*

That single response is the expected behavior: Get chat messages, the Compliance API endpoint for Claude Enterprise organizations, returns a chat's full message set whenever `limit` is omitted. For very long chats, page through them by passing `limit`, `after_id` or `before_id`. The response carries `has_more`, `first_id` and `last_id` for the cursor loop.

```bash
curl --fail-with-body -sS -G \
  "https://api.anthropic.com/v1/compliance/apps/chats/claude_chat_01H5CWunD7RpVJ5bHa8RCkja/messages" \
  -H "x-api-key: $ANTHROPIC_COMPLIANCE_ACCESS_KEY" \
  -H "anthropic-version: 2026-10-21" \
  --data-urlencode "limit=100"
```

The key in that request is a Compliance Access Key with the `read:compliance_user_data` scope. For chats of ordinary length, leaving `limit` off gets everything in one call.